Overnight, a data scientist named Kofi left Claude refactoring code on a remote GPU server. In the morning the job had been interrupted and had not picked itself up again, although he remembered it doing so before.

Claude Desktop v2.31226.0 (2026-10-08) changed SSH sessions in Code, which run on a remote host, to stop continuing an interrupted task on their own. To resume, the user selected the session in the sidebar.

The release also made stops easier to understand. A stopped task showed a message with Try again, where earlier there had been nothing to press. A task dropped because the host's sign-in expired while the app was closed said so. On that version, Kofi selects the session in the sidebar, reads the message, and presses Try again if the task shows as stopped.